Three short tests can be run on a Zoom Contact Center Android integration before deep debugging. Do the engagement context/status APIs give back valid values? Does the start/end flow complete once, end-to-end, for the target channel? Do listener callbacks fire on switch/end events with no stale state? The Zoom plugin in Anthropic's knowledge-work-plugins repository calls these its quick probes and lists them in its Contact Center Android preflight runbook.